The `ncr-writeup` skill of Anthropic's Claude for Manufacturing plugin defines three distinct outcomes for its recurrence search and says that they must not be collapsed. CAPA here means corrective and preventive action.

- `first_occurrence`: the search ran and found nothing.
- `recurrence_prior_capa_held`: it happened before, the fix worked, and this is something new.
- `recurrence_prior_capa_failed`: it happened before, and the fix did not hold.